**Briefing: the Docsworth plugin for Claude Code**

Docsworth is a plugin listed in the Claude marketplace, at claude.com/marketplace/plugins/docsworth. Its listing describes what it offers as "Team-owned, verified engineering knowledge for Claude Code." The descriptions below are the listing's own claims about the plugin.

**Terms used here**

- An *MCP server* is a server that uses the Model Context Protocol to give an application such as Claude Code access to outside information or tools.
- A *canonical page* is a page treated as the authoritative one on its topic.
- A *review SLA* (service-level agreement) is a commitment about when a page must be reviewed.
- A *runbook* is a written procedure for an operational task.
- A *PR*, or pull request, is a proposed change submitted for review.

**What the plugin contains**

The listing names two parts. The first is an MCP server, which the listing says "cites only canonical pages inside their review SLA." That phrase sets two conditions for a citation: the page must be canonical, and it must be inside its review SLA. By the listing's account, a page that fails either condition is not cited.

The second part is a set of skills for runbooks. They cover three activities, which are drafting, updating and verifying, and the listing states that this work goes through PRs.

**Summary**

Docsworth pairs a citation-restricted MCP server with runbook skills, and it presents the two together as engineering knowledge for Claude Code that a team owns and that has been verified.